**Getting JSON in a shape you define**

A service that turns invoices into records needs Claude's answer in a form that its code can expect, with the fields the developer has chosen. The developer can write that form down as a JSON schema and give it to Claude Platform, and the response will then follow it. The feature that does this is structured outputs.